Helen, a retired teacher, has installed Claude Desktop and granted it access to her desktop, but she is stuck at the message box. She has started drafting a long list of folder names and sorting instructions and wonders whether all of that is needed.

Two sentences are enough to start a file-organizing task in Claude Desktop:

```
Please help organize my desktop. Evaluate all of the scattered files and organize based on the contents inside of them.
```

The wording directs Claude to look at what each file holds. From there Claude scans the desktop, categorizes the files and builds a folder structure. Helen should add a line naming anything Claude shouldn't touch, and she can ask for her own categories in a follow-up message if the defaults don't suit her.